The Anthropic SDK performs a validation on non-streaming Messages API requests: it checks that they are not expected to exceed a 10-minute timeout. The check concerns how long the request to Claude is expected to take. For long-running requests, especially those over 10 minutes, the streaming Messages API and the Message Batches API are the alternatives to consider.